Upgrading to a paid plan in a photo-organising app unlocks a "print album" action straight away, even in an open chat. The code pushes the new tool into the list sent to Claude Fable 5.1, and the next response reports `prefix_binding_mismatch` with the pattern `tool_set_changed`.

That pattern belongs to preserved thinking, where the Claude API replays earlier `thinking` blocks only if the conversation before them, tools included, is unchanged. It means a plain tool was added to or removed from the list mid-conversation. The effect equals editing a tool's definition: thinking blocks minted before the change are invalidated. Dropping the tool when a plan lapses triggers the same report.

The app should add or withdraw tools by reference instead of changing the plain list. Under the `inline-tools-2026-09-15` beta, it can also append a `tool_addition` carrying the new definition.